Ravi, a QA engineer, sees Claude set a test server address with `export` in one step, then fail in the next step because the address is empty. His workaround is asking Claude to repeat the `export` at the front of every command.

The cause is that separate commands in Claude Code's Bash tool don't share a shell process, so an environment variable exported by one command isn't available in the next.

Claude Code offers two ways to make environment variables persist across Bash commands. Ravi can write a shell script holding his variables and set `CLAUDE_ENV_FILE` to that script before launching Claude Code. If the values need to be worked out each time, he can use a SessionStart hook to populate the file dynamically.